The Coinbase connector is listed in the Claude marketplace on claude.com with the summary "View Coinbase balances, orders and market data." It lets users view their Coinbase account in Claude. On the account side, a user can check balances, portfolios, past orders and fees. On the market side, the connector can look up products and market prices. Its access to the account is read-only.